Comparing gene expression between two cell types in spatial data, such as the example labels `T_cell` and `Tumor`, is one of the analyses that the Bio-Research plugin's scvi-tools skill (anthropics/knowledge-work-plugins) performs after training resolVI, its spatially-aware model from `scvi.external`. The predicted labels sit in `adata.obs["resolvi_celltype"]`, so that column name goes to `groupby` and the two types go to `group1` and `group2`. The method doing the comparison is `model.differential_expression`, and the example prints the first 20 rows of its result.

```python
de_results = model.differential_expression(
    adata, groupby="resolvi_celltype", group1="T_cell", group2="Tumor"
)
print(de_results.head(20))
```